**Q: My agent produced a chart image and my host app needs to fetch it from the session. Can the TypeScript Agent SDK do that? I'd expect it to throw if the file isn't there.**

`readFile(path, options?)` on the `Query` object reads a file from the session's filesystem, and Claude Code resolves the path against `cwd`. For binary files such as images, pass `{ encoding: 'base64' }`. Reads are capped at 1 MB by default, and `{ maxBytes }` changes the cap up to a ceiling of 10 MB.

A missing file resolves as `null`, as does a permission denial or a transport error. A successful read resolves with an `SDKControlReadFileResponse`.

```typescript
const file = await q.readFile("chart.png", { encoding: "base64", maxBytes: 5000000 });
if (file === null) console.log("not readable");
```

TypeScript SDK v0.2.121 or later is required.